`git`, `tmux` and `rg` (ripgrep) give a Claude Managed Agents (beta) cloud sandbox version control, terminal multiplexing and fast file search. This Anthropic-managed Linux container also holds `curl` and `wget` as HTTP clients, `jq` and `yq` for JSON and YAML, and `tar`, `zip` and `unzip` for archives. `make` and `cmake` are build systems, `sed`, `awk` and `grep` process text, `vim` and `nano` edit it, and `diff` and `patch` cover file comparison. `docker` is included for container management, but its availability is limited.